# Zoom Call Log Scopes: Reading Access Compared

Zoom's classic OAuth scopes for call logs are catalogued in the oauth skill of the Zoom plugin for Claude (partner-built/zoom-plugin in anthropics/knowledge-work-plugins). A scope names the access an app is granted, and the plugin's reference pairs each one with its associated APIs. Five call log scopes are listed: `phone_call_log:master`, `phone_call_log:read`, `phone_call_log:read:admin`, `phone_call_log:write` and `phone_call_log:write:admin`.

Three of the five are associated with APIs that retrieve data. They differ first in whose calls they reach. `phone_call_log:read` is for viewing the user's own call history information, `phone_call_log:read:admin` is for viewing all users' call history information, and `phone_call_log:master` is for viewing and managing all subaccounts' call logs.

| API | `phone_call_log:read` | `phone_call_log:read:admin` | `phone_call_log:master` |
|---|---|---|---|
| Get user's call history | Yes | No | No |
| Get user's call logs | Yes | Yes | Yes |
| Get call element | Yes | Yes | No |
| Get call history detail | Yes | Yes | No |
| Get call log details | Yes | Yes | Yes |
| Get account's call history | No | Yes | No |
| Get account's call logs | No | Yes | Yes |
| Get call history | No | Yes | No |
| Delete a user's call log | No | No | Yes |
| Delete a user's call history | No | No | Yes |

"Yes" means that the reference lists the API under that scope. The user-level read scope has five APIs, the admin read scope has seven, and the master scope has five, two of which delete data. Only Get user's call logs and Get call log details appear under all three.